**Q: My project's `CLAUDE.md` already says Claude may deploy to staging. That counts as permission for Claude Code's auto mode, right? It still got blocked.**

Not reliably. Auto mode's classifier, which reviews tool calls in place of routine permission prompts, might not count `CLAUDE.md` or auto memory as your approval. Even when those files allow the action, add an `autoMode.allow` entry for it in settings that the classifier reads, usually `~/.claude/settings.json`:

```json
{
  "autoMode": {
    "allow": [
      "$defaults",
      "Deploying `my-app` to staging is allowed"
    ]
  }
}
```

The `"$defaults"` item keeps the built-in rules in the list. After saving the entry, ask Claude to retry the deploy so the classifier checks the call again.